**Q: I'm new to Zoom development and want to put Zoom video into a Windows desktop app. Which UI frameworks does the Zoom plugin for Claude give guidance on?**

It covers three. The partner-built Zoom plugin in the anthropics/knowledge-work-plugins GitHub repository has a video-sdk skill, and that skill includes the UI Integration Guide for Zoom Video SDK Windows. The approaches it describes are:

1. **Win32 (native C++)**, which uses the SDK directly with no wrapper.
2. **WinForms (C# .NET)**, which requires a wrapper written in C++/CLI, a bridge layer between C# code and the native C++ SDK.
3. **WPF (C# .NET)**, which requires the C++/CLI wrapper plus a BitmapSource conversion for the video.

If you write C++, Win32 is the path. If you write C#, you choose between WinForms and WPF, and both need the wrapper.